A worker, in self-hosted Claude Managed Agents, is what runs an agent's built-in tools. Each session is created with the ID of an environment, and when the agent calls a built-in tool such as `bash`, the call runs on a worker that serves that environment. The `environment_id` given at session creation therefore determines which environment's workers execute the agent's commands.